Suppose a developer works in Claude Code all day while signed in with a Max plan, and that work never appears in the company's Console-based usage report. The cause is attribution: activity under a Claude subscription sign-in, whether Pro, Max, Team, or Enterprise, belongs to the user's claude.ai organization. Usage attributed there falls outside what the Claude Code Analytics API returns, so a dashboard built on that Admin API endpoint leaves it out.